A skill directory's children may not all arrive in one MCP (Model Context Protocol) response. The sign is a `nextCursor` field in the result, and the client fetches the next page by repeating the request with that value in the optional `cursor` parameter. The contract is the one `resources/list` already uses. SEP-2640, the Final Skills Extension proposal created 2026-04-23, adopts it unchanged for `resources/directory/read`.